**Briefing: Crossbeam for Claude, its stated uses and its "get" tools**

*What it is.* Crossbeam appears as a plugin in the Claude marketplace on claude.com, with an "Add to Claude" button. The listing describes it as a way to explore partner data and ecosystem insights inside Claude. Connecting a Claude workspace to Crossbeam is meant to carry what the listing calls Ecosystem Intelligence into AI workflows.

*What it is for.* The plugin works through the Crossbeam MCP Server, the server that gives Claude access to the user's partner and account data. The listing proposes three uses for it: uncovering co-sell opportunities, powering smarter prioritization and enriching AI responses with real-time ecosystem context. It says this happens without the user leaving the conversation.

*The largest tool group.* Eight of the plugin's tools have names that start with "get," listed here in alphabetical order:

1. `get_account_context`
2. `get_ecosystem_activity`
3. `get_list_context`
4. `get_partner_context`
5. `get_partner_opportunity_context`
6. `get_partner_overlaps_shared_context`
7. `get_partner_suggestions`
8. `get_partner_wishlist`

Five of these eight begin with "get_partner." The three that do not are named for an account, the ecosystem and a list.

*Attribution.* The three uses are claims made by the Crossbeam listing. The listing gives the tools by name only and does not assign a particular tool to a particular use.